**Three levels of content in a Zoom App**

Participants with different levels of authorization can be given different amounts of a Zoom App. Guests see read-only or minimal content, the middle group sees more but remains limited, and the top group has every feature. The two restricted views each include an authorize button. The Zoom plugin's guest mode example in Anthropic's `knowledge-work-plugins` repository builds these tiers as `showGuestView`, `showLimitedApp` and `showFullApp`. Here is the middle one:

```javascript
function showLimitedApp() {
  document.getElementById('app').innerHTML = `
    <h2>Welcome!</h2>
    <p>Authorize to unlock all features.</p>
    <div id="limited-content">
      <!-- Show more content than guest, but still limited -->
    </div>
    <button id="authorize-btn">Authorize for Full Access</button>
  `;
}
```